Replies from a ski-resort SMS bot run too long once the snow report comes back, so its developer wants to add a brief instruction right after each tool result. The Python SDK's tool runner (beta) executes tools for Claude, and calling `append_messages()` inside its loop takes over message history. The runner skips its automatic append for that iteration, so you supply the assistant message, the tool result and the follow-up together.

```python
runner = client.beta.messages.tool_runner(
    model="claude-opus-5-6",
    max_tokens=1024,
    max_iterations=10,
    tools=[get_snow_report],
    messages=[{"role": "user", "content": "How's the snow today?"}],
)

for message in runner:
    if message.stop_reason != "tool_use":
        continue

    tool_response = runner.generate_tool_call_response()
    if tool_response is not None:
        runner.append_messages(
            message,
            tool_response,
            {"role": "user", "content": "Please be concise."},
        )
```

`generate_tool_call_response()` runs the calls, so it belongs after the `tool_use` check. Other turns leave state untouched, letting the loop exit.